**Decision guide: which prompt injection protection covers a Claude computer use integration?**

Anthropic runs real-time prompt injection classifiers for computer use. They are probes that scan what enters Claude's context window and flag likely attacks, including text hidden in page content, instructions embedded in images and deceptive UI elements built to trick the agent. When they identify an attack, they adjust Claude's behavior. Whether they cover a given integration depends on how its tools are defined, according to Anthropic's May 13, 2026 best-practices article for the Claude 4.6 family and Claude Opus 4.7.

**If the integration uses the official tool type through the API,** the classifiers run on every request with nothing to configure:

```python
tools = [
    {
        "type": "computer_20251124",
        "name": "computer",
        "display_width_px": 1280,
        "display_height_px": 720,
    }
]
```

Protection is on by default. The classifiers work in parallel with the main model inference, at approximately zero added latency and no added cost.

**If the integration defines custom tools,** such as its own screenshot and click tools, the built-in classifiers did not run on its requests as of May 13, 2026. Anthropic said it was exploring how to extend the protection to custom computer and browser use implementations, and it invited developers to fill out the Prompt Injection Classifiers Interest Form.

**In either case,** Anthropic describes classifiers as one layer of defense and not a complete solution. It names human-in-the-loop confirmation as the single most effective mitigation regardless of classifier performance. The agent should pause and ask the user before irreversible actions such as submitting forms, making purchases, sending messages or modifying data.